**Egress proxy for production Claude Agent SDK deployments**

An egress proxy is an intermediary that outbound requests pass through on their way out of the container. In a production deployment of the Claude Agent SDK, outbound traffic should be routed through one. The proxy has three jobs: it enforces domain allowlists, it injects credentials, and it logs requests. The traffic in question includes the SDK's HTTPS calls to the model endpoint, such as `api.anthropic.com`, along with calls to any MCP servers or external tools the agents use.